**`operation` on a memory version**

`operation` states which kind of change a memory version records in a Claude API memory store (beta). `created` marks the first version in any memory's lineage. `modified` means an update changed the memory's `content`, its `path` or both, and writes that an agent makes through the filesystem mount show up as `modified` too. `deleted` means the memory was deleted. List Memory Versions accepts the same name as a query parameter.

```
GET /v1/memory_stores/{memory_store_id}/memory_versions?operation=modified
```